**Q: To control cost in Claude Managed Agents, I disabled `subagents.inline_agents`. Is that enough to keep all delegated work on my cheap worker?**

Only if dynamic workflows are off, and on the beta `multiagent_20261001` type they're on by default. Inline agents are ones that the coordinator defines itself, running on its model with all its tools. When the roster exists to pin cheaper workers or narrow tool sets, disabling `subagents.inline_agents` keeps the coordinator to the listed agents. With workflows on, also disable `workflows.inline_agents` and list those workers in `workflows.predefined_agents`. In Python:

```python
multiagent={
    "type": "multiagent_20261001",
    "subagents": {"type": "enabled", "predefined_agents": [worker.id],
                  "inline_agents": {"type": "disabled"}},
    "workflows": {"type": "enabled", "predefined_agents": [worker.id],
                  "inline_agents": {"type": "disabled"}},
}
```

If keeping the agent's cost down is the priority, `"workflows": {"type": "disabled"}` turns workflows off entirely.